`IBOAttendee` and `IBOAssistant`, the Attendee and Assistant role interfaces in the Zoom Windows Meeting SDK, both offer methods to join and leave breakout rooms, but the names are cased differently and the arguments differ. The attendee methods are `JoinBo()` and `LeaveBo()`, with a lowercase o, and apply to the assigned room. The assistant methods are `JoinBO(roomId)` and `LeaveBO()`, with a capital O, and the join call takes a room ID.

```cpp
attendee->JoinBo();         // IBOAttendee*
attendee->LeaveBo();
assistant->JoinBO(roomId);  // IBOAssistant*
assistant->LeaveBO();
```